**Reorganizing a memory store from past sessions (Claude API beta)**

Past sessions can be used to produce a reorganized version of a memory store in the Claude API beta. The work runs asynchronously, so the caller starts it and then polls for the outcome. Starting it takes one request:

```
POST /v1/dreams
```

The thing handed back for polling is called a dream, and the endpoint's name is Create a Dream.